**Q: I'm writing my first chat message with Zoom's Windows Meeting SDK. Am I right that passing 0 as the receiver sends it to everybody?**

Yes. `IChatMsgInfoBuilder` is the object used to assemble a chat message, and its `SetReceiver(unsigned int)` method treats 0 as everyone. The Windows chat example in the partner-built Zoom plugin, part of Anthropic's knowledge-work-plugins GitHub repository, documents three other core setters alongside it. `SetContent(const zchar_t*)` supplies the message text. `SetMessageType(SDKChatMessageType)` picks the kind of message, such as all, individual or waiting room. `SetThreadId(const zchar_t*)` sets the thread ID when the message is a reply. With `builder` obtained from the chat controller's `GetChatMessageBuilder()`, a message to the whole meeting looks like this:

```cpp
builder->SetContent(message);
builder->SetReceiver(0);  // 0 = everyone
builder->SetMessageType(SDKChatMessageType_To_All);
```